**Q: New to this. My remote MCP server dropped in the middle of a Claude Code session and `/mcp` says pending. Should I restart Claude Code?**

There's no need. When a remote Model Context Protocol (MCP) server drops mid-session, Claude Code starts by trying to reconnect it, up to five times. In an interactive session, the `/mcp` panel shows the server as pending while those attempts run.

If all five attempts fail, the status changes. Claude Code marks the server as failed, or as needing authentication when the server has to be authorized again. A failed server can be reconnected from `/mcp` without leaving your session.